A patent attorney's client distributes software built on the Anthropic SDK for Rust and is considering a counterclaim alleging that contributed code in the SDK infringes one of its patents. The attorney has to explain what filing would cost the client. Section 3 of the project's Individual Contributor License Agreement v2.2 addresses this. If any entity institutes patent litigation against the Contributor or any other entity, alleging that the Contribution, or the Work contributed to (the product Anthropic, PBC owns or manages), constitutes direct or contributory patent infringement, then any patent licenses granted to that entity under the Agreement for that Contribution or Work terminate. A cross-claim or counterclaim in a lawsuit counts as such litigation. Termination takes effect as of the date the litigation is filed.